Text editor is the name of the Claude API's Anthropic-provided tool for reading and editing files. With it, Claude can view a file, create a file and edit a file. Because the tool is client-side, each of those operations goes through the developer's implementation and does not run on Anthropic infrastructure. Anthropic defines the name, the schema and Claude's usage pattern, and it offers a reference implementation.